**A request with empty `messages` and no `system` or `tools`**

```json
{
  "model": "claude-opus-5-6",
  "max_tokens": 32768,
  "messages": [],
  "thread": { "type": "continue", "previous_message_id": "msg_01XFDUDYJgAACzvnptvVoYEL" },
  "resumption": { "type": "enabled", "token": "Er0BCkYIBxgC..." }
}
```

Nothing is missing from this Claude API body. The empty `messages` array and the absent `system` and `tools` fields are correct when resuming a paused turn on a message thread. It is a continue request for the Resumable Messages beta, made from the latest paused response and carrying the token under `resumption`. Send it with both beta headers, `resumption-2026-10-08` and `message-threads-2026-08-12`.